Semester's end at an online tutoring company means hundreds of student accounts close, each holding logins for a notes tool and a file drive. The developer wants the tokens destroyed but still wants to see later which connections each student had.

The tutoring agent runs on Claude Managed Agents, where each student's logins sit in a vault, the per-user collection of credentials for third-party services. Vaults are in beta and need the `managed-agents-2026-04-01` header. One request per student does the job:

```
POST /v1/vaults/{id}/archive
```

Archiving a vault cascades to every credential inside it, so no separate call per credential is needed. The secrets are purged, and the records are retained for auditing. Future sessions that reference the archived vault fail, while sessions that are already running continue.